Safety leads the morning view: `safety:` lines and safety-flagged diagnosis records sit on top, and the freshness banner comes second, never relegated to a footnote. Actions are then listed with issue, impact, next step, owner role and type (decision, investigation or observation). Below them appear output against plan, OEE and its three separate components, downtime ranked by minutes and by frequency, priced losses, and exceptions, each significant one carrying a traced reschedule move. "Blocked — safety status unknown," the counted data-problems table and the uncounted "Checked, nothing wrong" block close it. This is the Today panel of the dashboard that `morning-plant-pulse` publishes in the Claude for Manufacturing plugin.